A robotics developer keeps Claude Code open on his laptop for a control app and on a workshop computer for firmware, with a third session running in the cloud. Whenever the laptop session learns something the others need, he retypes it on the other machine.

Cross-session messaging in Claude Code addresses this. It lets Claude message his sessions on other machines, and it also lets Claude message his cloud sessions, which run on cloud infrastructure instead of on his own computer. Claude in the laptop session can therefore pass word to the workshop session or the cloud one.

Remote Control serves a different purpose. It connects claude.ai/code or the Claude mobile app to a session on his machine so that he can continue it from another device. For Claude itself to contact his other sessions, he uses cross-session messaging.